Before every small change to its tour-routing agent's delegation options, a theater company's script downloads the full set, edits one value and uploads everything again. The developer would like to drop that round trip if it's safe.

Claude Managed Agents, in beta under the `managed-agents-2026-04-01` header, stores those options in the agent's `multiagent` block, and partial updates are safe under one condition. The stored block and the update must both use the `multiagent_20261001` type. Then the update is merged in, and anything omitted keeps its stored value, at the top of the block as well as inside `subagents` and `workflows`.

With the `coordinator` type on either side, the block is replaced whole and omitted settings take defaults. Even in a merge, a `predefined_agents` list that is sent replaces the stored list, and a setting sent with a new `type` replaces the stored setting.